**Why can't I call `GetFinalMessage()` on my Go stream?**

I assumed I could finish streaming a Claude response and then call `stream.GetFinalMessage()`. My Go code won't accept it. Did I miss an import?

**Answer:** No import is missing. In the Anthropic Go SDK, the stream from `client.Messages.NewStreaming` has no `GetFinalMessage()` method. You build the final message yourself by feeding each event to `message.Accumulate`:

```go
stream := client.Messages.NewStreaming(ctx, params)
defer stream.Close()
message := anthropic.Message{}
for stream.Next() {
    if err := message.Accumulate(stream.Current()); err != nil { log.Fatal(err) }
}
if err := stream.Err(); err != nil { log.Fatal(err) }
```

`Accumulate` is a method of `anthropic.Message`, so declare the empty message before the loop and call it on every iteration. Once the loop and the error check are done, the full Messages API response is in `message.Content`.